**Q: I found an open-source tool that works with Claude. What's the proper way to connect it?**

Use an API key. The preferred way to access Anthropic services from third-party software, tools, or services is API key authentication through Claude Console or through a supported cloud provider. Open-source projects count as third-party tools, so the same guidance covers them. The other preferred option is linked billing, in apps that offer it: you link your own Claude Console organization to the app and pay Anthropic directly, without sharing an API key. The usage included in a Claude subscription plan serves a different purpose, since it is designed for ordinary use of native Anthropic applications such as the Claude apps and Claude Code.